**List, Get and Archive Session Thread (Claude API beta)**

List Session Threads, Get Session Thread and Archive Session Thread are Claude API beta endpoints for threads, which are addressed beneath the session they belong to. The listing call needs only `{session_id}`. Getting or archiving a thread also requires `{thread_id}`, and archiving is a `POST` to an `/archive` subpath.

```
GET  /v1/sessions/{session_id}/threads
GET  /v1/sessions/{session_id}/threads/{thread_id}
POST /v1/sessions/{session_id}/threads/{thread_id}/archive
```